**A pairing session: captioning catalog photos that are already online**

Two developers are writing a Python script for the Claude API.

**Mira:** Our product photos are hosted online. Do I download and encode each one?

**Tomas:** You can skip that. The Messages API takes an image as a block with `"type": "image"` inside a `user` message's `content` list, and the block's `source` object has a `type` of `"base64"`, `"url"` or `"file"`. The `"url"` type references a hosted image, so its bytes stay out of the request.

```python
import anthropic

client = anthropic.Anthropic()
image_url = "https://platform.claude.com/docs/images/vision-example.jpg"

message = client.messages.create(
    model="claude-opus-5-6",
    max_tokens=1024,
    messages=[{
        "role": "user",
        "content": [
            {"type": "image", "source": {"type": "url", "url": image_url}},
            {"type": "text", "text": "Describe this image."},
        ],
    }],
)
print(message)
```

**Mira:** You put the instruction last. Is that required?

**Tomas:** It is a preference. Claude's vision models, `claude-opus-5-6` among them, work best with the image ahead of the text. An image placed after text, or between pieces of text, still performs well, so choose image-then-text whenever the use case permits.

**Mira:** We may run this on Google Cloud later. Does the script carry over?

**Tomas:** That depends on the offering. Claude Models on Google Cloud (Google managed) accepts base64 sources only and has a lower request size limit than the Claude API, so this URL block would have to change. Claude Models on Google Cloud (Anthropic managed) is listed as stable without that note. Amazon Bedrock has no URL sources either.